A QA engineer, Hiroshi, loaded a test account's key into his terminal for an hour of Claude Code work. He is finished and wants that window back on his Claude subscription before he starts his next task.

Clearing the `ANTHROPIC_API_KEY` environment variable from the terminal does it, since Claude Code favors a key found there over a subscription and bills it at API pay-as-you-go rates. Each shell has its own command.

macOS or Linux:

```bash
unset ANTHROPIC_API_KEY
```

Windows CMD, with nothing after the equals sign:

```cmd
set ANTHROPIC_API_KEY=
```

Windows PowerShell:

```powershell
Remove-Item Env:ANTHROPIC_API_KEY
```

On macOS and Linux, `unset` is only a temporary removal. A key saved in a configuration file such as `~/.zshrc` needs a permanent removal from that file, and a permanent Windows variable is deleted in the System Environment Variables settings. Hiroshi can verify the active method with `/status` in Claude Code.